Reading an existing Messages thread and turning it into an Apple Note is a job for the Claude desktop app on a Mac, where extensions provide that access. A phone covers different tasks: drafting a new message, an email or a calendar event, and finding locations. Those actions come from the connection between the device's system apps and the Claude mobile app for iOS or Android.